**One design for three Zoom tasks**

The Zoom plugin is a partner-built Claude plugin in the anthropics/knowledge-work-plugins repository on GitHub. It helps plan, build and debug Zoom integrations. One of its reference documents is a guide titled "Meeting + Webhooks + OAuth Refresh Orchestration". The guide implements a single solution that does three jobs at once: it creates a meeting, processes webhook updates, and refreshes OAuth tokens safely. A webhook here is a request that Zoom sends to the app to report an event.

The guide organizes the work in two layers. The first layer is a chain of four plugin skills, used in this order:

1. `zoom-general` classifies the request.
2. `zoom-oauth` handles token brokerage and refresh control.
3. `zoom-rest-api` creates the meeting.
4. `zoom-webhooks` receives real-time updates.

The second layer is the application's own architecture, which the guide splits into four components:

- `TokenBroker` is the central access token cache, combined with a refresh lock.
- `MeetingService` makes REST calls and gets its tokens from the broker.
- `WebhookIngress` validates signatures, handles URL validation and enqueues events.
- `ProjectionWorker` applies events to meeting state.

Both lists have four entries, but they describe different things and do not pair off one to one. The skills are the plugin's route through the problem, while the components are pieces of code in the finished app. Classification by `zoom-general` has no counterpart among the components. Webhook handling goes the other way: one skill, `zoom-webhooks`, appears in the chain, while the design uses two components for events, one to accept and queue them and one to apply them.